**Team style guide: calling Claude with streaming from Python**

These rules cover code that uses the Anthropic Python SDK to stream Claude API responses.

**Rule 1. Reach for `client.messages.stream()` first.** It is the helper that Anthropic recommends over `messages.create(stream=True)`, because it accumulates state while the response arrives.

**Rule 2. Print text through `text_stream`, and match the keywords to the client.** `stream.text_stream` yields Claude's text in pieces. Synchronous modules write `with client.messages.stream(...) as stream:` and `for text in stream.text_stream:`. Async modules put `async` on both statements:

```python
async with async_client.messages.stream(
    model="claude-opus-5-6",
    max_tokens=64000,
    messages=[{"role": "user", "content": "Draft a welcome email"}]
) as stream:
    async for text in stream.text_stream:
        print(text, end="", flush=True)
```

Keep `end=""` and `flush=True` so that each piece shows up when it arrives.

**Rule 3. Pick the `thinking` form by model.** The `thinking` parameter configures Claude's reasoning. Send `{"type": "adaptive"}` to Opus 4.6+, Sonnet 4.6+, Fable and Mythos 5/5.1/5.2. Reserve `{"type": "enabled", "budget_tokens": N}` for older models. A reviewer should block any path that sends `budget_tokens` to Claude Opus 5.6, Claude Sonnet 5.6 or Claude Opus 5.5, since those models answer it with a 400 error.

**Rule 4. Set `display` whenever thinking text is shown or logged.** On Fable 5/5.1/5.2, Mythos 5/5.1/5.2, Opus 4.7+ and Sonnet 5+, `display` defaults to omitted, which yields empty thinking text. Code that expects to read that text on these models passes `thinking={"type": "adaptive", "display": "summarized"}`. When a bug report mentions blank reasoning on one of them, check for this field before looking at the event loop.